A machine learning researcher has Claude Code downloading a large dataset with a command that runs inside the sandbox. She wants her terminal back for other work and types `/background`. A question appears before anything moves, and she is tempted to dismiss it without reading.

She should read it. Claude Code 2.1.353 (December 18, 2026) changed `/background` to ask first in one specific situation: a sandboxed command is running, and going ahead would cost that command its network access. Her download depends on the network, so the question tells her that it is at risk. She can hold off until the download completes and run `/background` afterward, or go ahead knowing that the command will lose its network access.